An integrations admin provides staff with connectors in Claude Desktop and does not want any to vanish because of old syntax.

Claude Desktop v1.40609.0 (2026-08-27) deprecated these forms in `managedMcpServers` entries, accepted until October 7, 2026, 12:00 PM Pacific Time:

- The `scopes` list becomes `scope`.
- `transport: "builtin"` and `source` are removed.
- `authorityHost` becomes `azureCloud: "us-gov-high"` for a GCC High tenant.
- `oauth` as a number or string becomes `true` or an `oauth` object.
- `oauth.scopes` or a list-valued `oauth.scope` becomes `oauth.scope` as one space-separated string.
- An entry without `transport` needs `transport: "http"`, `"sse"` or `"stdio"`, except a built-in Microsoft 365 or GitHub entry, which takes none.

After the cut-off, an invalid entry makes that connector unavailable until it is rewritten.